**Client settings (MCP Inspector web client)**

**Client settings** is a control in the header of the MCP Inspector web client, the graphical interface of the Model Context Protocol Inspector. It holds install-level configuration, so its values are shared by every server in the Inspector. The Inspector saves these values to `client.json`, apart from the client secret of the enterprise identity provider (IdP), which goes to the secret store. The webhook receiver address in the same dialog is not saved at all and lasts only for the life of the process.